**A personal Claude Code preference that fails in one repository**

You switched spinner tips off in your home-directory settings, `~/.claude/settings.json`, yet they still show in one project while staying hidden in all the others. A likely explanation is that the team enabled `spinnerTipsEnabled` in that project's `.claude/settings.json`. When both files set the key, Claude Code goes with the team's value, since the shared project level has higher precedence than the user level.